**Why a Claude Code plugin's hooks file fails to load**

When a hooks file referenced from a Claude Code plugin manifest doesn't load, check whether its outermost keys are event names like `PreToolUse`. Event names at the top level are correct only for an object written inline in `plugin.json`, as in this example:

```json
{
  "hooks": {
    "PostToolUse": [
      {
        "matcher": "Write|Edit",
        "hooks": [
          { "type": "command", "command": "\"${CLAUDE_PLUGIN_ROOT}\"/scripts/format.sh" }
        ]
      }
    ]
  }
}
```

Here the outer `hooks` is the manifest key, and its value is the unwrapped event map. Moving that value alone into its own file breaks loading. A separate file needs what `hooks/hooks.json` has: a top-level `"hooks"` wrapper around the events.